Anthropic's guide "Zero Trust for AI agents" cautions that input sanitization does not translate directly from traditional technologies to agents. It draws the contrast with SQL injection, which has well-defined patterns and constrained input fields. Agent inputs are freeform and unpredictable, which in the guide's view makes simple enforcement rules insufficient for protecting an agent.